A catering company has separate guides for menus, allergen labels, staffing and invoices, some with long reference tables. The developer hesitates to give Claude all of them, fearing that a simple staffing question will carry the cost of every page.

Agent Skills on Claude Platform load in stages, so not every token has an immediate cost. At startup, the metadata of all Skills is pre-loaded, and that metadata is just each Skill's name and description. Claude reads a Skill's `SKILL.md` file only when that Skill becomes relevant, and it reads additional files only as needed. For the staffing question, the invoice Skill contributes only its name and description. One caution remains: once Claude loads a `SKILL.md`, each of its tokens competes with conversation history and other context, so the file should still be concise.